Part C of the firm-associate path in the `/cold-start-interview` skill, in Anthropic's claude-for-legal litigation-legal plugin, requests two seed documents, or example files for Claude to learn from. One is the case theory memo, if one exists, and the other is a prior brief in house style from any case. From the brief Claude extracts citation format (Bluebook, ALWD, local rules), section structure, heading conventions, tone (aggressive or measured) and length norms. These feed `/brief-section-drafter`, which then drafts in the firm's style instead of a generic template.